The owner of a plumbing business complains that his dispatchers get two alerts for a single missed call, and now and then no alert for a call at all. His developer suspects the notifications are being delivered badly.

Both symptoms are common with Zoom Phone webhooks, according to the phone reference in the Zoom plugin, a partner-built Claude plugin in the anthropics/knowledge-work-plugins repository. It says to acknowledge each webhook quickly with `200` or `204` and to process it asynchronously. The receiver should implement idempotency, so that a repeated event has no second effect, keyed by event ID or call identifiers. Retries and occasional ordering variance are to be expected. For events that never arrive, the reference says to validate the event subscription scope and verify the webhook logs before blaming delivery.